**Domain filters carry over, but not every web tool option does**

Because Claude Managed Agents (beta) and the Messages API share the `allowed_domains` and `blocked_domains` fields, it is easy to assume that the rest of a Messages API web tool definition transfers too. It does not transfer in full. When writing the `web_search` and `web_fetch` entries in the `configs` of an agent toolset, leave out three options that the toolset does not offer: `max_uses`, `citations`, and `cache_control`.